The `anthropic-beta: ce-plugins-2026-09-01` header is accepted by the Set Plugin Installation Setting endpoint of the Claude Plugins API, but it is not required. A request that leaves it out must send the `anthropic-version` header. The endpoint, `POST /v1/organizations/plugins/{plugin_id}/installation_settings/{target}`, is available only to Claude Enterprise organizations and writes an organization-owned Plugin's installation setting.